# Design Note: What Claude Puts in an OAuth Authorization Request

When a user connects a remote MCP server, Claude sends an authorization request to the server's authorization server. Two parts of that request affect how a connector is designed: the PKCE challenge, which is fixed, and the scopes, which the developer can steer.

## PKCE is always present

PKCE (RFC 7636) protects the authorization code with a code challenge. Every authorization request from Claude carries a `code_challenge` with `code_challenge_method=S256`. The registration mechanism makes no difference: Dynamic Client Registration, a Client ID Metadata Document and Anthropic-held client credentials all produce the same behavior. The authorization server must therefore support S256 PKCE.

Support also has to be visible. Under the MCP authorization spec, the authorization server's metadata must contain `"code_challenge_methods_supported": ["S256"]`, so that a spec-compliant client can verify support before starting.

## Scopes come from three places

| Location | Effect on the request |
| - | - |
| `scope` parameter in the `WWW-Authenticate` header of the MCP server's `401` | Controls which scopes Claude requests |
| `scopes_supported` in the protected resource metadata | Claude requests these scopes when the `401` has no `scope` parameter |
| `scopes_supported` in the authorization server metadata | Claude appends `offline_access` if it is listed here |

The field name `scopes_supported` appears in two different documents with different effects. The protected resource metadata, which describes the MCP server, supplies the default scope set. The authorization server's own metadata triggers the addition of `offline_access`, which Claude appends in order to obtain a refresh token. A connector that wants a narrower request than its advertised list should send the `scope` parameter on the `401`.